**Q: Everyone signs in to our MCP server with their own account, and our record IDs are random UUIDs. Is having a valid ID enough for us to allow the request?**

No, check the person as well. When people sign in to an MCP (Model Context Protocol) server with their own accounts, the server should save who may use each handle, meaning the ID that a tool returns for a record it created. The list might contain only the creator, or it might contain everyone on a team. Refuse any request from a person who isn't on that list.

To learn who sent a request, use the `subject` field of the OAuth access token that comes with it. You have to set that field first, because until you do, `subject` is `None` for everyone.